# Worked example: grading six candidate redirect URIs

A team building on Claude Platform OAuth (a Beta Service that can change and might not be suitable for production use) drafts the addresses to which `auth.claude.com` may send the browser after approval.

| Candidate | Verdict |
| --- | --- |
| `https://app.example.com/oauth/done` | Valid: HTTPS, no fragment |
| `http://staging.example.com/oauth/done` | Invalid: HTTP on a host that isn't local |
| `https://app.example.com/#/oauth` | Invalid: contains a fragment |
| `https://*.example.com/oauth/done` | Doesn't cover subdomains: there's no wildcard matching |
| `http://[::1]:8080/callback` | Valid: local-development URIs on `localhost`, `127.0.0.1`, or `[::1]` may use HTTP |
| `http://localhost:*/callback` | Valid: an asterisk port on a local-development URI matches any port |

**Counting.** The team runs twelve preview hosts and hoped that one pattern would serve them all. Matching is exact, with no prefixes either, so each host would need its own entry, and an app can register 10 at most. The team keeps production, an HTTPS staging address, and the asterisk-port entry.

**Testing a miss.** A developer sends a `redirect_uri` that nobody registered and waits for an error on it. None arrives, since `auth.claude.com` redirects errors only to a URI that matches a registered one.

**Reusing the value.** The chosen URI appears again at `https://auth.claude.com/v1/oauth/token`. A request with `grant_type` set to `authorization_code` must repeat the `redirect_uri` from the authorization request, along with `code`, the PKCE `code_verifier`, and client authentication: `client_id`, `client_assertion_type`, and `client_assertion` (or `client_secret` in place of the last two, for a confidential client). The other grant, `refresh_token`, needs the `refresh_token` and client authentication, and takes its customer's tokens forward without the callback values.